**Every sign-in seems to come from the load balancer**

Priya, a network engineer, reads the audit events from her team's Claude apps gateway, the private HTTPS endpoint that developers' Claude Code sessions go through. Each event shows a load balancer address instead of a developer's IP.

The setting she needs is `listen.trusted_proxies` in `gateway.yaml`. The gateway honors `X-Forwarded-For` only when the TCP peer is in that list. In Anthropic's AWS example, a working example rather than a supported production deployment, an internal Application Load Balancer (ALB) fronts both the ECS and EKS tracks. Its nodes take addresses from the subnets it is attached to, so she lists those subnets' CIDRs:

```yaml
listen:
  trusted_proxies: [<your-alb-subnet-cidrs>]
```

Every host in those subnets is now trusted as a proxy. Her corporate ingress CIDR must not overlap them, and she must keep out untrusted workloads that could spoof client IPs via `X-Forwarded-For`.